**Context editing stays on the Messages endpoint, so I'm treating it as having the same eligibility as Messages itself. Correct?**

Half correct. Context editing, which you configure with `context_management` on `/v1/messages`, matches the core Claude Messages API on zero data retention (ZDR): it is eligible under Legacy ZDR and under Enterprise Frontier Safeguards (EFS ZDR, in beta). Its edits, tool use clearing and thinking clearing, are applied in real time.

The two differ on HIPAA readiness. The Messages API is HIPAA eligible, and context editing is not. A request that uses context editing remains outside HIPAA readiness for that feature even when it succeeds, so protected health information must not go through it.